**Q: I expected the TypeScript Agent SDK to give me typed parameters for each MCP tool, but autocomplete shows nothing useful. Did I set something up wrong?**

Your setup is not the cause. The TypeScript Agent SDK describes the arguments of MCP (Model Context Protocol) tools with `McpInput`, which is deliberately an open object:

```typescript
type McpInput = {
  [k: string]: unknown;
};
```

The type places no constraints on field names or values, because each MCP server defines its own parameters. To learn which fields a specific tool accepts, consult that server's own tool schema. Two tools named in the `mcp__<server>__<tool>` form can take completely different arguments while both being typed as `McpInput`.